The finance controller asks the legal team three things about a subsidiary's recurring state filing: when it is due, when it was last submitted, and what it cost. A junior attorney wants all three answers in one spot. The entity-compliance skill in Anthropic's claude-for-legal corporate-legal plugin records each filing in `compliance-tracker.yaml` with these fields:

```yaml
filings:
  - type: "[Annual Report / Franchise Tax / Statement of Information / Biennial Statement / other]"
    due_date: "[YYYY-MM-DD]"
    due_basis: "[fixed date / anniversary month / other]"
    last_filed: "[date or null]"
    last_fee: "[amount or null]"
    status: "[current / due_soon / overdue / unknown]"
    confirmed_good_standing: "[date or null]"
    notes: ""
```

The controller's answers sit in `due_date`, written as YYYY-MM-DD, in `last_filed` and in `last_fee`. The `due_basis` field says how the deadline is set: a fixed date, an anniversary month, or something else. The tracker's header states that deadlines are reference only and need confirming with the registered agent or Secretary of State.